**First week with Claude Managed Agents. Session webhooks show up fine, yet `vault.created` never does. What did I miss?**

Check two things: the endpoint's event list and its workspace. In Managed Agents (beta), an endpoint is made of a URL, a signing secret and a list of `data.type` values, and it's sent only the types on that list. If `vault.created` isn't among them, it won't arrive.

Endpoints are also tied to a single workspace. Open the Webhooks page in the Claude Console at `platform.claude.com/settings/webhooks?workspace=default` and use the workspace picker to select the workspace you want the endpoint in.

Subscribe before you need the event: anything emitted while no endpoint was subscribed to that type is never delivered, even if you subscribe afterward.